**My background jobs keep running after my Claude loop crashes. Where should cleanup go?**

*I call the Messages API from Python and run slow tools in the background. When a request fails, the work is left dangling.*

Put the cleanup in a `finally` block around the loop. Anthropic's async tool loop tutorial for the Claude Messages API starts its Python program this way:

```python
try:
    run_loop()
finally:
    end_running_calls()
```

Here `run_loop()` sends requests and answers tool calls, and `end_running_calls()` is the cleanup. It runs whenever the loop stops, including after a failed request or an error during a wait. The cleanup adds to `messages` any final results that the loop never sent. It also stops the work behind each running call, meaning a call answered so far only with a running result, and closes that call with a `failed` result in `messages`.